# Worked Example: Setting Up Claude in Spanish

Lucía lives in Mexico City and uses the Claude desktop app. The interface is in English, and she would like it in Spanish. Claude's web and desktop applications come in multiple languages, so the change is available to her.

She opens the "Language" section from her profile icon and sees two Spanish entries: Spanish (Latin America) and Spanish (Spain). These are distinct options, and she selects Spanish (Latin America). A colleague in Madrid making the same change could take Spanish (Spain). A teammate who wants Portuguese would find one entry, labeled Portuguese (Brazilian).

After Lucía makes her choice, the interface switches over automatically and appears in Spanish.

Next she considers voice mode, where Claude listens to what she says and answers by speaking. Her interface choice does not settle this, because voice mode holds its own language setting separate from the display language. She goes to Settings > General, finds Voice > Language, and chooses there the language she wants Claude to speak and listen to.

The result is two selections made in two places. The one reached through the profile icon governs how the desktop app looks, and the one under Voice > Language governs spoken conversations in voice mode.